**Q: I assume the Legal Builder Hub installer gives me a short AI-written overview of a skill before I install it, so I don't have to read the whole thing?**

It does the opposite. The skill installer in Anthropic's Legal Builder Hub plugin (claude-for-legal repository) shows you the full raw `SKILL.md` of the community skill, not an AI summary, and it does this before anything is written. The README gives the reasoning: "A summary is a convenience; a skill that does something dodgy has to do it in text the raw display will show." This raw display is one of the plugin's four layers of defense, none of which is considered sufficient alone.